Marketers who want Claude to work on paid and organic acquisition, attribution models, tracking QA (quality assurance), reporting reconciliation, incrementality or channel investment can find a plugin for those tasks in the Claude marketplace. Sixteen read-only skills make up the package, among them attribution-ads-ga4 and attribution-budget-decisions. It can be added to Claude from its marketplace page, and its name is Attribution PPC & Organic - Automations.app.